Having just moved to Sydney, a software developer named Wei keeps seeing one official title mentioned in the Claude Help Center's information for Australian users. He assumes that it refers to a team inside Anthropic that handles safety reports for Claude.

The title is eSafety Commissioner, and it belongs to a government regulator rather than an Anthropic team. The eSafety Commissioner is the Australian Government's independent online safety regulator. Its role has two parts: helping to safeguard Australians at risk of online harms, and promoting safer, more positive online experiences. Anthropic describes this role in the article "Report a Concern: Australian DIS Standard compliance", which concerns the Digital Industry Standard. If Wei wants further information, that article links to the eSafety Commissioner's website.